Sibling organizations under one parent organization do not gain Access Transparency, Anthropic's audit record of employee access to covered content, because one of them attached an encryption key. Even on Claude Enterprise, where the feature can turn on organization-wide, the reach ends at the organization that took the step. An administrator of a parent with several organizations should keep this boundary in mind when attaching a customer-managed encryption key (CMEK).